Eight small services at an online bookstore call Claude, and the platform team wrote a wrapper that inserts the same location setting into each request. New services keep bypassing the wrapper, and nobody is sure where their requests get processed.

The bookstore uses Claude Platform on AWS, which Anthropic operates behind AWS authentication and billing. The per-request parameter `inference_geo`, supported on Claude 4.6 and later models, picks the geography where inference runs. When a request leaves it out, the workspace's `default_inference_geo` applies if one is configured. Otherwise the request uses `global`, meaning any Anthropic-operated data center worldwide.

Configuring `default_inference_geo` on the workspace therefore covers the services that skip the wrapper. A second workspace-level control, `allowed_inference_geos`, is also available on Claude Platform on AWS as one of the workspace-level restrictions on inference geography.